**Q: Would four or five big product lines be enough detail for the product revenue table in the initiating-coverage skill? I assumed so.**

No. Task 2 (financial modeling) of the initiating-coverage skill, in the equity-research plugin of Anthropic's financial-services repository, says the revenue-by-product table "Must have granular sub-categories (not just 3-5 top-level categories)." That is one of six key requirements for the table. The others are to show absolute revenue in $M for each category, calculate each category's % of total revenue, show year-over-year (YoY) growth % for each category, show mix shift over time (how the categories' shares of revenue change), and link all projections to the Assumptions tab. The table is sized at 20-30 rows.